`CLAUDE_CODE_TOOL_MEMORY_LIMIT` is the opt-in switch for memory cgroup support that Claude Code 2.1.233 (August 14, 2026) added on Linux. A cgroup is a Linux control group, and here it applies to the commands that the Bash tool runs. The purpose of the feature was to keep a runaway build from stalling the Claude Code session.